**What can `https://claude.ai/code/...` links actually open? Just the Code home screen?**

More than that. These universal links, which are regular web addresses that can hand off to the Claude mobile app, reach the same Code routes as the `claude://` scheme on iOS and Android. They can open the Claude Code new-session composer, an existing session, or the new-session composer prefilled with a GitHub repository, a branch, and prompt text such as "Fix the failing test." With the Claude app installed, the operating system opens the destination in the app; without it, the link opens in the browser. The account needs Claude Code access.